Elena's document pipeline picks up replies that paused partway. To save space, it trims the blocks returned so far before sending them back, and it rebuilds the request from current settings. The follow-up call now fails with HTTP 400.

The beta Claude Messages API returns `resumption_request_changed` in `error.details.error_code` for either of two reasons. The request may differ from the paused request in a field that it must keep. Or the blocks appended to it may not be the complete blocks that were returned before the pause.

The error message names the first field that differs, so Elena starts there and sends the same value that the paused request had. She also removes the trimming step so that the complete blocks go back. Storing the original request alongside the returned blocks lets her pipeline resend both faithfully.